A developer sketching a store-translation product asks whether a standard machine translation engine would be enough, since it is the obvious starting point. Reversia, a Paris-based translation platform for Shopify stores, tried that route first. Its first version used a conventional machine translation engine, and it ran into the same problems Reversia had seen in other apps. The output was overly literal, and the engine produced significant errors when processing HTML content, the markup in which web pages are written. Speed did not improve either: launching a new language still took two to three weeks of manual work. That time went to coordinating translations, verifying internal links, and checking that nothing was missed. Reversia later rebuilt its translation layer on a large language model and chose Claude.